**Seeing what the SDK sends to the model**

A participant in the Agent SDK Workshop may want to view the complete context that the Python Claude Agent SDK passes to the model for the guided demo agent. The flag for this is `--show-prompt`, attached to the demo subcommand:

```bash
./workshop demo --show-prompt
```

To simply start that agent, the participant leaves the flag off and enters `./workshop demo`. Windows users prefix either form with `python`, giving `python workshop demo --show-prompt` for the context view.